**If our network tooling manages IP ranges through Claude's Admin API, is that a second list next to the one in the settings page? And can we retire the page entirely?**

There's only one list. The beta Admin API (header `anthropic-beta: admin-ip-allowlist-2026-10-22`) lets the systems that manage your networks read and replace the same IP allowlist that appears on the settings page in the Claude Console or claude.ai.

You still need the page for one job, though. The API can't turn the allowlist on or off. That switch is in settings, and someone who manages the allowlist, such as an admin or owner, operates it. Your tooling can own the contents of the list while a person controls whether it's on.